Claude has just drafted a client report for a freelance consultant, and it looks polished enough to send unread. Two competencies of the 4D Framework for AI Fluency, whose other two are Delegation and Description, describe what she should do first.

Discernment is thoughtfully and critically evaluating AI outputs, processes, behaviors and interactions. It covers assessing quality, accuracy and appropriateness, and determining areas for improvement. She checks the figures, judges whether the tone suits this client, and marks a thin section for revision.

Diligence is using AI responsibly and ethically. It includes making thoughtful choices about AI systems and interactions, maintaining transparency, and taking accountability for AI-assisted work. She is open with the client that Claude helped with the draft, and she answers for everything in the report herself.